A dashboard that totals the tokens removed by Claude API context editing (beta, header `context-management-2025-06-27`) can read the same key from every applied edit, but counting the removed items takes a different key per strategy. Picture a response in which 3 thinking turns worth 15,000 tokens and 8 tool uses worth 50,000 tokens were cleared. The 3 arrives as `cleared_thinking_turns` on the `clear_thinking_20251015` entry, and the 8 arrives as `cleared_tool_uses` on the `clear_tool_uses_20250919` entry. Both token figures are found under `cleared_input_tokens`, within the entries of `context_management.applied_edits`.